When a case passes to a new student at the end of a semester, its handoff memo lists the deadlines still pending and the history of communications. Claude for Law School Clinics, the legal-clinic plugin in Anthropic's claude-for-legal repository, draws both from other files. For the communications history it reads the log kept under the case's identifier, `client-comms/[case-id]/log.md`, and for the pending deadlines it reads `deadlines.yaml`.